**Cowork sessions that always export metadata only**

Several kinds of Claude Cowork activity send only metadata over OpenTelemetry (Team and Enterprise plans), even when content capture is turned on: sessions started on the web, sessions started in the mobile app, scheduled tasks running in the cloud, and, where chat and Cowork are unified, chats that Claude moves into the cloud. Sessions launched from Claude Desktop are different, whether they execute locally or in the cloud, because they are the ones governed by the `otlpContentCapture` device policy.